**Worked example: three repository tasks with the Codacy plugin**

Suppose a developer maintains a repository that already exists on Codacy Cloud and has added the Codacy plugin from the Claude marketplace. The plugin provides Codacy skills for Claude Code, for querying issues, enriching code reviews and configuring Codacy for a project. The developer has three tasks, and each maps to one skill.

**Task 1: check a few files locally.** The developer wants static analysis, an inspection of code that does not run it, on some edited files. The matching skill is codacy-analysis-cli, which runs the Codacy Analysis CLI locally on either repositories or specific files. Installation, initialization and dependency management are among the things the skill handles, along with dry-runs and analysis with JSON output.

**Task 2: get test coverage into Codacy.** The repository has tests but no coverage reporting. For this the plugin has setup-coverage, which detects testing frameworks, CI/CD pipelines and coverage gaps. Having found what is absent, it adds the pieces needed to generate coverage and upload it, so that reporting is set up in the repository and upload to Codacy is configured.

**Task 3: tune the repository's Codacy configuration.** Because the repository is an existing Codacy Cloud repository, configure-codacy-cloud applies. It imports the current config, suggests higher-signal tools and patterns, and reanalyzes. Unlike the first task, this one involves no local analysis, because the skill tunes the configuration directly on the cloud.